Holding an agent to one fixed release of a skill, instead of whichever is latest, requires an explicit setting in Claude Managed Agents (beta). A skill is file-based expertise attached through the agent's `skills` array, and an entry that names no release falls back to `latest`. Both custom skills and Anthropic's pre-built skills accept a pin. To set one, put the specific version in the entry's optional `version` field.